**The log says the push was ok. Is the agent's work saved?**

I'm experienced with ops and planned to treat my self-hosted Claude Managed Agents server logs as proof. I see a `git push ref` line with an `outcome` of `ok`.

**Answer:** That line doesn't prove it. On a self-hosted Claude Managed Agents server, the `git push ref` log line can show an `outcome` of `ok` for a push that the Git host rejected. Check the branch on your Git host before you treat the agent's work as saved. For instance, if you told the agent to push to `agent/fix-tests`, look at that branch on the host and confirm that the agent's commits are there.